**I've used enough tools that wipe their settings on upgrade. I assume I'll have to redo setup every time the claude-for-legal Product Counsel plugin updates?**

That isn't necessary. The Product Counsel plugin (`product-legal`) in the `anthropics/claude-for-legal` repository keeps its configuration at this path:

```
~/.claude/plugins/config/claude-for-legal/product-legal/CLAUDE.md
```

The file survives plugin updates, so setup only has to be run once. Setup here means the cold-start interview, `/product-legal:cold-start-interview`, which writes that file from an interview plus your past launch reviews. An update gives you no reason to repeat it. A change in your company's risk posture does: the plugin's README advises re-running setup after a new regulator, a new consent decree or a new general counsel.